Wei set the gateway to add containers automatically when processor use climbs. Developers still complain about replies that hang in Claude Code, and the cluster hasn't added a single container.

This can happen when Claude apps gateway is autoscaled on CPU. Each replica, one running copy of the gateway, sends at most 256 requests upstream at once by default. A replica at that limit queues further requests without triggering a scale-out.

To fix the target, Wei finds the moments when replicas logged the warning containing `client requests are open`, which appears while more requests are open than the limit allows. She notes the CPU level that those replicas showed at the time and sets the autoscaling target below that level, so that scale-out isn't set at a CPU level that queuing replicas stay under.